**`parent_agent_id`**

`parent_agent_id` is an attribute on Claude Code's OpenTelemetry events, and it requires v2.1.310 or later. It holds the `agent_id` (the subagent identifier) of the agent that spawned, or last resumed, the subagent that raised the event. When that spawning or resuming agent is the main session, the attribute is absent. Like `agent_id`, it is attached only to events and never to metrics.